**Enterprise plan. Nobody here remembers touching the workspace's enable switch, but it's on, and Claude still answers after we disabled "Respond in all channels". How did that happen?**

Setup probably did it. On the Enterprise plan, launching Claude Tag setup for a single Slack workspace turns on that workspace's own switch, **Enable Claude Tag in this workspace**. **Respond in all channels** only sets the default, and turning it off doesn't stop Claude where a workspace's own switch is on, so Claude keeps responding there.

To change that, open the workspace's page from the **Channels** tab under **Claude's access**. Turn the switch off at the top of the **General** tab, or click **Use inherited setting** so the workspace follows its parent again.